"Are people really using it, and do they stick around?" asks the head of a small studio that makes a note-taking tool. Her product manager realizes these are two questions and wants the right numbers for each.

The metrics-review skill in Anthropic's product-management plugin (knowledge-work-plugins repository) lists them as two L1 health categories. Engagement asks whether active users are getting value. Its metrics are DAU, WAU and MAU (daily, weekly and monthly active users), the DAU/MAU ratio or stickiness (the fraction of monthly users who come back daily), core action frequency, session depth and feature adoption. Retention asks whether users are coming back. Its metrics are D1, D7 and D30 retention (the % returning after 1, 7 and 30 days), cohort retention curves for each signup group, churn rate (% of users or revenue lost per period) and resurrection rate (% of churned users who come back).